`group_list_viewed` and `group_member_list_viewed` are two Claude Compliance API activity types that record viewing rather than changes. `group_list_viewed` means that an admin viewed the list of RBAC (role-based access control) groups, and the object has no `group_id` field. `group_member_list_viewed` means that an admin viewed the members of a single RBAC group, which its required `group_id` string identifies. Both are returned by `GET /v1/compliance/activities`, the endpoint that lists compliance activities.